**Mounted GitHub repositories: token scope**

A mounted GitHub repository in a Claude Managed Agents (beta) session comes with a token, and code in the sandbox can use that token to fetch from and push to the repository for as long as the session lasts. The recommended token is a fine-grained one carrying the minimum permissions. Write access belongs on it only when pushing is part of the agent's job.